**How billing accounts map to organizations**

A billing account in Claude for Government, the funding pool of dollar credit that Anthropic sets up for a tenant, can serve more than one organization. The link is exclusive in only one direction: each organization is tied to exactly one billing account, while several organizations may share the same account. An organization is never linked to two billing accounts at once.